Receiving a session's audio as raw data in the Zoom Video SDK for Linux happens through callbacks, one of which is the mixed-audio callback for all participants:

```cpp
virtual void onMixedAudioRawDataReceived(AudioRawData* data_) override {
    char* buffer = data_->GetBuffer();       // PCM 16-bit
}
```

A subscription comes first. The Zoom plugin's Linux guide (anthropics/knowledge-work-plugins) makes it from `onSessionJoin` or `onUserAudioStatusChanged`, by fetching an `IZoomVideoSDKAudioHelper` with `video_sdk_obj->getAudioHelper()`, where `video_sdk_obj` is the SDK object, and calling its `subscribe()` method.